# Decision guide: which key, and whether to pass `organization_id`, for Get Plugin Marketplace

`GET /v1/organizations/plugin_marketplaces/{marketplace_id}` in the Claude API's Plugins API retrieves a plugin marketplace. Work through these questions before calling it.

**Is the organization eligible?** It must be a Claude Enterprise organization. If it is a Claude Platform (Claude Console) organization, or if HIPAA readiness is enabled for it, the Plugins API is unavailable.

**Which credential do you hold?** An Admin API key qualifies when it has `read:plugins` or `read:org_audit`. A Compliance Access Key qualifies when it has `read:compliance_org_data`, but that scope counts only while the Compliance API is enabled.

**Are you reading the organization the key was created in?** Then the optional `organization_id` query parameter can be left out.

**Are you reading a child organization of a parent?** This needs a key with `read:org_audit` or `read:compliance_org_data` that was created for all of the parent organization's linked organizations. With such a key, set `organization_id` to the child's UUID or to its `org_`-prefixed ID, and the request reads that child instead of the key's own organization.

**Do you hold any other kind of key?** The only value it may pass in `organization_id` is the ID of its own organization. Naming a different organization produces a 404.

**Does the key lack an organization of its own?** In that case `organization_id` stops being optional. Such a key has to include the parameter on every call to this endpoint.